**500 errors on older files after moving from a directory to a bucket**

*I'm new to this. My self-hosted Claude Managed Agents server runs on one host and kept Files API data in a local directory. Yesterday I switched to a bucket, and now requests for the older files come back with `500`. Did I lose them?*

That error is the expected result of the switch. Files remain in the store where they were first saved, which for yours is the directory, and files in an earlier directory return `500` until you change the server back to that directory. Keep the directory. An earlier bucket behaves differently, because the server can continue to read one that it has access to. The self-hosted Files API is in preview.